**Where should a newcomer to the Model Context Protocol project begin?**

*Brand new here. I want to help with MCP but have no idea where to start.*

The MCP Contributor Ladder (SEP-2148, a Final process proposal created 2026-01-15) suggests four starting points. Read the Contributing Guide at https://modelcontextprotocol.io/community/contributing. Join the community channels, which are Discord and GitHub Discussions. To find something concrete to work on, search for issues that carry the `good-first-issue` or `help-wanted` tag. You can also attend working group meetings, and participating in working group discussions is itself recognized as a contribution to MCP.